Diego, who mentors junior developers at a game studio, faces two recurring problems. A new hire asked him what to learn next with Claude Code, and several colleagues keep sending him the same questions.

The Champion Kit plugin for Claude Code has two commands for this, grouped as "Bring people along". For the new hire, Diego runs `/champion-kit:climb`. It works out which step a teammate is on and what to try next; the kit has its own steps of AI adoption, which aren't part of the Claude Code docs. The same command can also look at Diego himself or at his team.

For the repeated questions, he runs `/champion-kit:faq`, which turns repeat questions into an answer the team can find.